What can a customer's team open in a bucket they hold, and what stays closed to them? Closed is the encrypted store of the prompts and instructions that the business serving them with Claude put into their traffic. Open are two other kinds of record, which expose a portion of that same text. Enterprise Frontier Safeguards (EFS) calls the encrypted store Sealed Safety Data. The readable records are Safety Cases and Transcripts, the latter being readable copies of prompts and responses.